**One Haiku, three Sonnets, four Opus models and more**

A single Haiku model, `claude-haiku-5-5`, can have its paused turns continued. Sonnet has three such models, `claude-sonnet-5`, `claude-sonnet-5-5` and `claude-sonnet-5-6`, while Opus has four: `claude-opus-4-8`, `claude-opus-5`, `claude-opus-5-5` and `claude-opus-5-6`. Fable contributes `claude-fable-5`, `claude-fable-5-1` and `claude-fable-5-2`, and Mythos contributes `claude-mythos-5`, `claude-mythos-5-1` and `claude-mythos-5-2`. Together they are the supported models for Resumable Messages, a beta feature of Claude Platform.